**Q: A colleague says that with Claude Tag, Claude can start watching a related channel, like an incident channel, without anyone telling it to. Is that true?**

Your colleague is right. In the Claude Code 2.1.273 release, Claude Tag was changed so that Claude starts watching related public channels on its own. The example the changelog gives is an incident channel that a conversation depends on. Before this change, Claude started watching such channels only when asked.

The change was described for public channels that are related to the conversation, so both conditions apply: the channel is public, and it is related.